Three things puzzle the developer of a beekeeping log app whose parallel Claude review was cut short by a laptop reboot. The second launch finished quickly. Two identical tasks queued together both ran. And a week later, old answers were still coming back.

All three follow from how the journal works in Claude Platform's orchestration mode example (Python). The journal is a local JSON file of finished subagent results, looked up by a hash of each prompt.

- After an interruption, a rerun recomputes just the subtasks that never completed.
- Deduplication applies from one run to the next. Within a single fan-out wave, meaning one batch of parallel subagents, duplicates are not removed, so repeated prompts are best dropped before queuing.
- A recorded result is returned for as long as the file exists. Deleting the journal file is the way to start fresh.